**We serve customers from two Claude organizations. Seems harmless to accept the Platform Zero Data Retention terms in one now and sort out traffic later, right?**

It isn't harmless. Accepting these terms too early can give zero data retention (ZDR) to end customers, your platform's own customers, who aren't eligible for it. With several organizations on Claude Platform the risk spreads, because accepting in one linked organization can also turn on ZDR in the others. So if you offer ZDR from both organizations, separate eligible traffic from other traffic in both before you accept anywhere. After that, accept the terms in each organization, unless your organizations are linked.